# Briefing: What datapack-builder Looks For, and Where It Ends Up

**Subject.** The datapack-builder skill, in the Investment Banking plugin of Anthropic's financial-services GitHub repository, guides Claude in turning company information into an Excel data pack for investment committee review.

**Opening phase.** The workflow starts with Document Processing and Data Extraction. Its five steps, in order, are to analyze source data, extract financial statements, extract operating metrics, extract market and industry data, and note key context.

**Inputs.** In the first step, Claude works from uploaded documents, web search for public filings, or data on an MCP (Model Context Protocol) server. It is told to find the financial statements, which typically span 3-5 historical years, and to identify management projections if they are included. The fiscal year end date is noted. Data quality problems are to be flagged immediately.

**Profit and loss.** Income statement history fills Tab 2, Historical Financials. The tab runs from revenue by segment or product line through cost of goods sold or cost of revenue to gross profit and gross margin %. Operating expenses are detailed as S&M (sales and marketing), R&D (research and development) and G&A (general and administrative). EBITDA, meaning earnings before interest, taxes, depreciation and amortization, appears with Adjusted EBITDA. Below-the-line items, namely depreciation and amortization, interest and taxes, lead to net income.

**Cash.** Tab 4, the Cash Flow Statement, analyzes how cash is generated and used. The skill prefers the indirect method for operating cash flow. Investing cash flow covers capex (capital expenditure), acquisitions and asset sales, and financing cash flow covers debt issuance and repayment, equity and dividends. Net change in cash and the beginning and ending balances complete the tab.